**How to hold a voice conversation with Claude on the web or Claude Desktop**

Voice mode lets you speak to Claude and listen to its answers. These steps cover the browser and Claude Desktop.

1. Log in to your Claude account and start a new chat.
2. Select the sound wave symbol in the lower right corner of the chat window.
3. Say what you want. Your words automatically fill the chat input as your prompt.
4. Finish your thought, and Claude responds to carry the conversation on.
5. When you want to leave, click the "Stop" button, also in the lower right corner of the chat window. Voice mode stays active until you click it.

**What to expect while talking.** The default way of talking is hands-free mode, in which Claude listens continuously and answers once you have finished a thought. It is designed to handle natural pauses without cutting you off, so you can speak at your own pace. Should Claude interrupt anyway, start speaking again, and it will stop and listen. A quiet room gives hands-free mode its best conditions.

**Picking a different voice.** Several voices are offered the first time you start voice mode, and every language comes with its own set. To change your choice afterward, open Settings > Capabilities and scroll down to Voice settings. If Voice isn't there, look in Settings > General instead. Clicking an option plays a preview, and a second click on it stops the preview.

**Usage.** Voice conversations count toward the regular usage limits of your subscription plan.